The `auto` policy's notion of intent in Claude Managed Agents (beta) excludes four things: tool results, fetched webpages, MCP server responses, and messages between session threads. Exclusion does not make them invisible, since the server can read them as part of the session and their content can influence a later decision. A tool result can also count as evidence that a condition you set in a `user.message` event is met, which means a false result can lead the server to allow the call.